**Cloudflare as subprocessor for the MCP tunnels research preview**

As a subprocessor for the research preview of MCP tunnels on Claude Platform, Cloudflare provides the outbound transport between Anthropic and your private Model Context Protocol (MCP) servers. It cannot read MCP request or response payloads. It does receive four kinds of connection metadata:

- the egress IP address of the host running cloudflared, Cloudflare's open-source tunnel connector
- a cloudflared host fingerprint
- connection timing and byte-volume
- the `*.tunnel.anthropic.com` subdomain assigned to your tunnel

Anthropic's agreement with Cloudflare restricts how Cloudflare may use this telemetry.